# Annotated listing: a complete refusal recovery routine for the Claude API in Python

The program below uses fallback credit (beta), which discounts a retry on another model when it sends the token from a refusal.

```python
import anthropic

client = anthropic.Anthropic()
messages = [{"role": "user", "content": "How do I prevent buffer overflows in C?"}]

def send(model, messages, token=None):  # (1)
    return client.beta.messages.create(
        model=model,
        max_tokens=1024,
        cache_control={"type": "ephemeral"},
        messages=messages,
        fallback_credit_token=token or anthropic.omit,
        betas=["fallback-credit-2026-07-01"],
    )

def continuation(content):  # (2)
    blocks = [block for block in content if block.type != "tool_use"]
    if blocks and blocks[-1].type == "text":
        blocks[-1] = blocks[-1].model_copy(update={"text": blocks[-1].text.rstrip()})
    return {"role": "assistant", "content": blocks}

response = send("claude-opus-5-5", messages)
details = response.stop_details
if details and details.type == "refusal":  # (3)
    token = details.fallback_credit_token
    attempts = []  # (4)
    if token:
        if details.fallback_has_prefill_claim is not False:
            attempts.append(([*messages, continuation(response.content)], token))
        attempts.append((messages, token))
    types = {block.type for block in response.content}
    if types.isdisjoint({"server_tool_use", "mcp_tool_use"}):
        attempts.append((messages, None))

    for index, (retry_messages, retry_token) in enumerate(attempts, start=1):  # (5)
        try:
            response = send("claude-opus-4-8", retry_messages, retry_token)
            break
        except anthropic.BadRequestError:
            if index == len(attempts):
                raise
print(response.model)
```

1. One helper keeps `max_tokens`, `cache_control` and the beta header identical on every call. `anthropic.omit` leaves the token parameter out when there is no token.
2. The refused content becomes an assistant turn, minus its `tool_use` blocks, and a final text block loses its trailing whitespace. This turn is appended to the original messages.
3. Recovery begins only if `stop_details` is present and has type `"refusal"`; the token is read from the same object.
4. The order is fixed: continue with the token, resend with the token, resend without it. The tokenless entry is skipped when server tools have run, as it would repeat them.
5. Each pair goes to the fallback model, `claude-opus-4-8`. Success breaks the loop, a 400 moves on to the next pair, and a 400 on the final pair is re-raised.